**Q: I run a team of reps. Anthropic's knowledge-work-plugins sales plugin has skills meant for managers too, doesn't it?**

It does. Two skills in the plugin are written for sales leaders. The first, `team-pipeline`, gives a leader's view of a team's pipeline broken out by rep and by stage, and it includes at-risk deals and coaching moments.

The second, `rep-context`, prepares a leader for a 1:1 with a single rep. It covers that rep's pipeline, recent activity and where the rep may need help. Use `team-pipeline` to look across the whole team, and `rep-context` before sitting down with one person.